One investor's statement shows an ending balance that a controller at a private fund does not trust. It has not been sent yet, and he wants to know which line, if any, disagrees with the fund's own figures.

The `nav-tieout` component of the Statement Auditor plugin in the Claude marketplace does this comparison. It ties an LP statement, the statement for a limited partner in the fund, to the fund's NAV pack, where NAV stands for net asset value. The method is to recompute the LP's capital account from the NAV components and then flag any line that doesn't agree. A flagged line shows the controller where statement and NAV pack differ.

Timing is part of the instruction: the listing says to use `nav-tieout` before LP statements are distributed, which matches his situation.